**Q: One of my MCP tools takes a long time, and I want to show progress, allow cancelling, and maybe ask the user something halfway through. Is there working TypeScript code I can read?**

The MCP TypeScript SDK repository, modelcontextprotocol/typescript-sdk, keeps runnable server-and-client pairs under `examples/`. Look at `streaming` for long-running tools: it covers reporting progress, sending log messages, and handling cancellation. Asking the user for input in the middle of a call is known as elicitation, and the `elicitation` example demonstrates it. A third example, `subscriptions`, shows how a server notifies subscribed clients when resources change.